`ingest/<payer>/ingest.sql` is the claims converter in the LOAD-CLAIMS guide of the anthropics/healthcare fraud-detection skill, and it is a `.js` file instead for X12 and FHIR data. The first pattern below is for SQL databases and the second for CSV or Parquet:

```sql
INSERT INTO claims SELECT their_col AS claim_id, … FROM src.schema.table
CREATE TABLE claims AS SELECT … FROM read_csv('<glob>', …)
```

The target is `~/.claude/data/healthcare/fraud-detection/data-cache/corpus.duckdb`, and `claims-schema.sql` must be applied to it first.